**`.mcp.json` for deployment servers**

A project's `.mcp.json` file defines the MCP servers Claude Code uses, under the `mcpServers` key. An HTTP deployment server has four fields: `type`, `url`, `headers`, and `timeout`. Every environment's server reads a token variable of its own, such as `DEPLOY_DEV_TOKEN`, `DEPLOY_STAGING_TOKEN`, or `DEPLOY_PROD_TOKEN`.

```json
{
  "mcpServers": {
    "deploy-staging": {
      "type": "http",
      "url": "https://deploy.example.com/mcp/staging",
      "headers": { "Authorization": "Bearer ${DEPLOY_STAGING_TOKEN}" },
      "timeout": 600000
    }
  }
}
```